**`client.beta.vaults.create` (Claude Managed Agents, Python SDK)**

`client.beta.vaults.create`, in the `beta` namespace of the Anthropic Python SDK, creates a vault, which is a per-user container of credentials for Managed Agents. The `display_name` argument is the name that shows up in the Console. The `metadata` argument is a dict where you typically store your internal user ID, so the vault can be mapped back to a record in your own database.

```python
from anthropic import Anthropic

client = Anthropic()
vault = client.beta.vaults.create(
    display_name="Cookbook demo user",
    metadata={"internal_user_id": "u_demo_001", "team": "engineering"},
)
print(f"vault: {vault.id}")
```